Audio blocks and resource links are examples of MCP content that has no tool result equivalent in Claude Managed Agents (beta). If an MCP server tool, wrapped as a custom tool and served by a self-hosted sandbox worker, returns such content, it surfaces as an error. Errors of this kind come in addition to the error tool results that the worker posts for tool errors reported by the server.